**Testing an MCP tunnel for Claude Platform on my laptop, with the MCP server on loopback. Which file and key let the proxy reach it?**

Edit `config/mcp-proxy.yaml` and write a YAML list of CIDRs under `upstream:`, then `allowed_ips:`.

```yaml
upstream:
  allowed_ips:
    - 10.0.0.0/8
    - 172.16.0.0/12
    - 192.168.0.0/16
    - 127.0.0.0/8       # loopback, for local testing only
```

The loopback range `127.0.0.0/8` is outside the proxy's default, which covers only the three RFC1918 private ranges shown above it. Treat that entry as something for local testing only. The private ranges are written out because `allowed_ips` replaces the default list, so include whichever of them your other upstream MCP servers use. MCP tunnels are in research preview.